**Sending a mod's records to OpenTelemetry**

Records produced by a Claude Code mod, meaning extension code that comes in a plugin, can be delivered to the user's OpenTelemetry collector. Every mod gained that ability on November 30, 2026, with version 2.1.333 of Claude Code. Someone looking through the collector for these records finds them under the name `claude_code.plugin_event`.